Before launch week, the operations lead at a drone flight-logging company must decide who will ask Anthropic to enable registration through Claude. The company is on a Team plan, and IT has offered to create a tailor-made role.

For sign-up from your connector (Signing in with Claude, beta), finding the connector in the Claude Console and requesting its review takes a single Claude account that holds two roles. In the Console organization, the account needs the Admin role. In the claude.ai organization that owns the listing, it needs a role that manages the listing.

On a Team or Enterprise plan, that second role should be Owner or Primary owner. A custom role like the one IT proposes might not work, and the claude.ai role named Admin can't manage listings at all, even though Admin is correct on the Console side.